Real work gets blocked, with no drop in underlying spend, when a Claude Enterprise group's ceiling sits below what its members need. Growing usage can look the same from the admin's side, since both situations show up as repeated raises to that group's spend cap. The response differs by cause. If usage is the symptom, change settings such as the model default or effort level. If the cap itself is wrong, re-base it.